A travel agency records which agents speak Portuguese or handle cruise bookings, and its workforce coordinator wants those abilities added to Zoom Contact Center whenever someone finishes a course.

Zoom Contact Center has APIs for skills and skill categories, and the Zoom plugin for Claude lists their classic OAuth scopes in `classic-scopes.md`. The scope `contact_center_skill:write:admin` ("Manage all contact center skill information") covers creating, updating and deleting both skills and skill categories, plus Assign user's skills and Unassign user's skill. The scope `contact_center_skill:read:admin` ("View all contact center skill information") covers Get a skill, List skills, Get a skill category, List skill categories and List user's skills. The coordinator's integration would check an agent with List user's skills under the read scope, call Create a skill if the skill does not exist yet, and then call Assign user's skills, the last two under the write scope.